**Q: We're in a hurry and the winner looks obvious. Does Claude for Manufacturing's trade-study-report treat the weighting check as something we can skip?**

It doesn't. The trade-study-report skill tells Claude to run the sensitivity analysis every time and never treat it as optional. A sensitivity analysis here means varying the criterion weights across a plausible range to see how the ranking responds. The report covers where the winner flips, which criterion the decision actually rests on, and whether some option never wins under any plausible weighting. The skill gives its reason in one line: "a recommendation with no sensitivity check is a spreadsheet, not a decision." It also points out that weights are subjective, since somebody decided them, and leaving out the check hides how much that choice mattered.